Authentication through App Attest lets an iOS or macOS app send Claude API requests from the user's device with no API key in the shipped app and no proxy for the developer to operate. Each installation proves through Apple's App Attest service that it is genuine, and Anthropic responds with a short-lived access token that bills usage to the developer's workspace. The method is available only when requests go to the Claude API at `api.anthropic.com`. Apps use it through the Claude for Foundation Models Swift package, which is in beta and requires the OS 27 betas.